An intern opens a folder of finished figures and panics: the files run from 18 straight to 28. He assumes nine went missing and starts drafting an apology.

Nothing is lost. In Task 4 (Chart Generation) of the initiating-coverage skill, from Anthropic's anthropics/financial-services repository, the 25 required charts occupy two blocks of numbers. Charts 01-18 cover stock price, revenue, company overview, milestones, organizational structure, products, customers, margins, free cash flow, operating metrics, scenarios, market size and competition. Charts 28-34 are the DCF (discounted cash flow) sensitivity heatmap, DCF waterfall, trading comps scatter, peer multiples comparison, valuation football field, price target scenarios and historical valuation multiples.

Numbers 19-27 and 35 are reserved for the 10 optional charts and are filled only if those charts are created. A folder with 01-18 and 28-34 holds the complete required set of 25.